**Q: One known binder as a positive control should be enough for a binder-gauntlet dossier, shouldn't it?**

No. The dossier template in binder-gauntlet, part of Anthropic's life-sciences GitHub repository, calls for four kinds of control. One or more positive controls are listed with name and provenance, in a form such as "chain B of PDB xxxx". The other three kinds are scrambles, an unrelated folded protein and a decoy target.

All of them go through the identical protocol used for the binder designs, and all are reported with their numbers. They belong in section 1, "Binding evidence beyond the objective", and the template's general rule is that control numbers sit beside design numbers.